**Q: Checking my scope list for the Zoom Team Chat API. I have `chat_message:write`, and I believe `chat_channel:read` is the one for listing channels. Correct?**

Yes, that matches. The team-chat skill in the partner-built Zoom plugin, from Anthropic's knowledge-work-plugins repository, lists two typical OAuth scopes for the Team Chat API:

```
chat_message:write
chat_channel:read
```

It marks `chat_channel:read` as the scope for listing channels. A scope is a permission attached to the token, and these two belong to the user-level Team Chat API, which authenticates with User OAuth (authorization code) so that messages appear as a user. The skill calls them typical, so treat the pair as the usual starting set. The bot-level Chatbot API has its own typical "scope", `imchat:bot`.